The Rovo MCP server settings, managed by an organization's admin, control which read, write and delete operations are available through the Atlassian connector for Claude. Two groups of tools start out disabled: Jira delete tools and project-administration tools. They stay off unless the organization admin enables them, so they are unavailable to Claude until that step is taken.